# Budget memo: pricing a reasoning workload on Claude Fable 5.2

**Workload.** A long-horizon agent is expected to use 50 million input tokens and 5 million output tokens each month. One million tokens is one MTok.

**List price.** When Anthropic released Claude Fable 5.2 (`claude-fable-5-2`) and Claude Mythos 5.2 (`claude-mythos-5-2`) on November 9, 2026, it set one price for the pair: $8 USD per MTok of input and $40 USD per MTok of output. Both were built for demanding reasoning and long-horizon agentic work.

| Line | Volume | Rate | Monthly cost |
|---|---|---|---|
| Input | 50 MTok | $8 | $400 |
| Output | 5 MTok | $40 | $200 |
| Total | | | $600 |

**Model choice.** Price does not separate the two models, but eligibility does. Claude Mythos 5.2 was limited to organizations verified through one of Anthropic's verification programs, such as the Cyber Verification Program. This team has no such verification, so the plan uses Claude Fable 5.2.

**Where to buy it.** Claude Fable 5.2 launched on the Claude API, Amazon Bedrock (`bedrock-runtime`), Claude Platform on AWS, both variants of Claude Models on Google Cloud (Anthropic managed and Google managed), and Claude in Microsoft Foundry.

**Optional speed.** The $600 figure excludes fast mode, which arrived for both models the same day and offered output up to 2.5x faster at premium pricing. It covered Messages API requests on the Claude API, the two Google Cloud variants, and Microsoft Foundry, where it was a separate deployment.

**Terms to accept.** Both models required 30-day data retention. They weren't offered under zero data retention unless Anthropic expressly authorized it.